**Q: I mix both styles: some tools revealed by reference, others defined in full inside a message. How many beta headers does that take, and do the two styles go in different spots?**

One header is enough. On the Claude API, `inline-tools-2026-09-15` enables changes by value (a full tool definition in an appended `role: "system"` message) and also covers changes by reference (pointing at a tool that is already declared). There is no need to add `mid-conversation-tool-changes-2026-07-01` alongside it.

Placement works the same way for both styles, so your harness needs only one set of rules. Among them, a tool change may not sit directly after a paused assistant turn, whether it is by value or by reference.